**Q: Can I send PDFs to Claude on Microsoft Foundry? Ideally I'd upload each one once and point to it by ID afterwards.**

You can send PDFs: on Microsoft Foundry, PDF support is available for all Claude models through the Messages API. The upload-once approach has a condition attached. It relies on a `file_id` source, where the `document` block refers to a file uploaded with the Files API, and Foundry requires a Hosted on Anthropic deployment for that kind of source.

Check your deployment type before writing a Python block like this one, where `file_upload` is the object returned by `client.files.upload`:

```python
document_block = {
    "type": "document",
    "source": {"type": "file", "file_id": file_upload.id},
}
```